**Walk me through going live with a cheaper Claude API configuration. Also, several teams share our API key. Does that matter?**

Make each keep-or-revert call locally, from eval evidence. Before cutover, shadow-run the winning configuration on live traffic; this roughly doubles production spend while it runs, so get it approved separately. Cut over, and leave the eval running afterward. The savings are then confirmed in the usage and cost reports, after cutover and not before. The shared key does matter at that last step. The confirmation holds only where the traffic is attributable to your workload, and a key used by several teams can prevent that attribution.